**Spotting when an organization joined a parent organization**

The attachment of an organization to a parent organization leaves a record in the Claude Compliance API activity feed. That record answers two questions: which organization was attached, given as a UUID in `attached_organization_uuid`, and which parent it joined, given in `parent_organization_id`. Among the results of `GET /v1/compliance/activities`, the entry can be recognized by its type:

```json
{
  "type": "parent_organization_child_attached",
  "parent_organization_id": "parent_org_01HX..."
}
```